The GitHub repository modelcontextprotocol/ext-skills is where the official specification of the Model Context Protocol (MCP) Skills extension is published. Within the repository, the specification sits at the path `specification/beta/skills.mdx`. An overview of the extension is also available on the MCP website. The Skills Over MCP Working Group maintains the extension, whose identifier is `io.modelcontextprotocol/skills`.